**Event order when a session is paused for a tool**

*Session is idle, stop reason `requires_action`. I want to return the tool output and also add a system note. One request or two? Which goes first?*

Use one request, with the tool result first. In Claude Managed Agents (beta), `requires_action` means the session has pending tool events for you to resolve. While it's idle with that stop reason, a `system.message` must trail a tool result event in the same request, so place the result earlier in the `events` list and the system message after it.

Sessions with async tools, where the agent calls its tools from scripts that it writes, have another option in this state: they can accept a `user.message` followed by a `system.message`. Either way, the agent's primary model must support `system.message`.